`ManagedAgentsAgent` is the agent class supplied by `@ag-ui/claude-managed-agents`, the adapter between Claude Managed Agents and AG-UI, and it is a plain AG-UI `AbstractAgent`. Anthropic's copilot-kit-ag-ui quickstart registers it in a self-hosted `CopilotSseRuntime` and renders the conversation with CopilotKit's stock `CopilotChat` component inside `CopilotKitProvider`, with no custom chat code. The whole integration sits in `server/src/index.ts`, which runs on Express, takes its CORS settings from `ALLOWED_ORIGINS`, and serves `web/dist` as static files when the front end has been built.